At a youth arts charity, the operations manager has opened Claude's admin console for the first time. She has two worries. She cannot tell where the controls she needs are located, and she does not know which changes are hers to make and which belong to the executive director.

Both questions are covered in Anthropic's on-demand webinar "Claude IT Setup for Nonprofits," a working session for whoever administers Claude at a nonprofit. The session shows where each setting lives in the admin console. It also identifies which settings need a leadership decision before the administrator changes them. After watching, she can sort her work into two groups: settings she can locate and adjust, and settings she should take to the director for a decision first. The order matters for that second group, since the decision comes before the change.